**Q: We're weighing multilingual SEO spending. Am I right that Automations.app's Search Console Skills plugin can lay out opportunities by country and language?**

Yes, and by page locale too. The `sc-localization-rollout` skill prepares an opportunity matrix that covers country, language and page locale, intended for multilingual SEO investment. The Claude marketplace listing for the plugin gives two things that the skill works from: Search Console and approved business context. Localization is one of the topics that the plugin's description names for its 12 skills, next to others such as migrations and structured data.